**A cost check before enabling Claude in a new Slack workspace**

Setting `enabled = true` on a Slack workspace through Anthropic's Terraform provider switches Claude on in all channels without their own value. Claude Tag has no monthly cap of its own on that use unless a person has saved one in claude.ai. A Claude Enterprise organization using the beta Terraform resources on a freshly connected workspace should therefore first check the Claude Tag spend limit.